**What users see when an Entra ID credential can't be renewed**

An expired or revoked refresh token ends silent renewal for users of the device-code or browser sign-in flow in Claude Desktop on 3P with Microsoft Foundry. Broker flow users reach the same point when the OS identity broker stops being able to renew the token silently. In each case the app offers a way back into the configured in-app Entra ID sign-in flow: a prompt labeled **Sign in again**.